"Where are the synopses?" asks the developer of a film festival's submission portal. The call that sent 900 entries to Claude returned without an error, but the returned value holds no text from the model.

That is how the Message Batches API works, because processing is asynchronous. In the Go SDK, `client.Messages.Batches.New` hands back a batch object that describes the job:

```go
batch, err := client.Messages.Batches.New(ctx, anthropic.MessageBatchNewParams{
    Requests: requests, // []anthropic.MessageBatchNewParamsRequest
})
if err != nil {
    log.Fatal(err)
}
fmt.Println(batch.ID, batch.ProcessingStatus)
```

Two fields drive what happens next. `batch.ID` identifies the batch in later calls, so the portal saves it. `batch.ProcessingStatus` reports the batch's state. The portal passes the ID to `Get` until the status is `anthropic.MessageBatchProcessingStatusEnded`, and then passes it to `ResultsStreaming`, which is where the synopses finally appear.